The `name` written in a skill's `SKILL.md` file doubles as its display name when the request that creates a custom skill for Claude Managed Agents (beta) says nothing else. A developer who prefers a different label can send one of up to 255 characters, even if another skill in the workspace already uses it. The optional field that carries this explicit label is `display_name`.